A structured-output schema for the Claude API should have a place for every possible reply. Wherever the prompt lets a value be missing, the schema should allow `null`. On Claude Opus 5.6 and Claude Sonnet 5.6, a nullable string is written like this:

```json
{"type": ["string", "null"]}
```

After a schema failure (`stop_reason: "schema_enforcement_failed"`), resending rarely helps if the input lacks a required value or is a case that the schema can't express. Log such a request or pass it to a person.